An administrator who wants Claude Desktop on 3P to authenticate to Google Cloud's Agent Platform (formerly Vertex AI) with a service-account JSON file has to tell the app where that file is. The app takes the file's full path as a string, and with no path configured it uses Application Default Credentials. The setting for this path is `inferenceVertexCredentialsFile`, supported from Claude Desktop version 1.2581.0 onward.